Naming the retry models yourself or delegating the choice to the refusal category: server-side fallback (beta) offers both for requests declined by Claude Opus 5.6. Delegating carries a caveat, since the refusal stands if its category has no default model. On a supported platform, send the `server-side-fallback-2026-07-01` beta header and express the choice in one parameter, giving it a list of permitted models or the value `"default"`. That parameter is `fallbacks` (C# and Go: `Fallbacks`).